**Q: Experienced Rust dev here. Inside the `Errored` arm of a Message Batch result I have `result.error`. What's the way to get the error's kind from it with the Anthropic SDK?**

Convert a reference to it into an `anthropic::ErrorEvent`, then call `kind()` on the converted value: `anthropic::ErrorEvent::from(&result.error).kind()`. The value prints with the debug formatter, and including the request's `custom_id` shows which entry of the batch failed:

```rust
let mut results = batches.results(&batch.id).await?;
while let Some(line) = results.try_next().await? {
    let id = line.custom_id;
    if let MessageBatchResult::Errored(result) = line.result {
        eprintln!("[{id}] {:?}", anthropic::ErrorEvent::from(&result.error).kind());
    }
}
```

This loop reports only errored requests from Claude's Message Batches API. Canceled or expired requests are different cases of `MessageBatchResult`, and in a full `match` they go to a catch-all arm that uses `other.kind()`.